**When stored events agree with current Security posture results**

A `null` `attestation` from the Compliance API's Security posture endpoint agrees with a newest stored activity of `lapsed`. It also agrees with `cleared` or with no activity, provided the entry isn't `failed` with a `null` `current_value`. A present attestation agrees when its `attested_at` equals the `created_at` of the newest `attested`, `changed`, or `renewed` activity, the statuses pair, and `state` is `in_force` or `null`. After a `lapsed` `accepted_risk` activity, an attestation may also remain with the earlier activity's time in `check_passing` or `setting_changed`. The daily check's decision table calls each case Match.